Lucía, an e-commerce analyst, added a second table to her revenue query, and the total more than tripled with no error message. She wants to find out what happened.

The `/validate-data` skill, in the data plugin of Anthropic's knowledge-work-plugins repository, calls this join explosion: a many-to-many join silently multiplies rows, inflating counts and sums. The skill detects it by comparing row counts before and after the join:

```sql
-- Check row count before and after join
SELECT COUNT(*) FROM table_a;  -- 1,000
SELECT COUNT(*) FROM table_a a JOIN table_b b ON a.id = b.a_id;  -- 3,500 (uh oh)
```

In this illustration, 1,000 rows became 3,500 after the join. When the count rises like that, the skill says to investigate the join relationship and ask whether it is really 1:1 or 1:many. Lucía can run the same two counts on her own tables.